# Scope and pagination in the Compliance API activity feed

The Claude API's Compliance API exposes an activity feed at `GET /v1/compliance/activities`, an endpoint named "Query compliance activities". It returns a paginated list of compliance activities, and the list can be filtered by various criteria.

**The tenant.** Results belong to the authenticated tenant. When the caller's organization has a parent organization, the parent is the tenant. An organization with no parent is its own tenant.

**Activities that span organizations.** Certain activities apply to several organizations at once. These are some sign-in, failed sign-in and sign-out activities, along with some changes to the parent organization's security settings. For such an activity, the feed records one copy per organization it applies to. Each copy carries its own `id`, and its `organization_id` and `organization_uuid` name the organization that received the copy.

**The key decides whether copies appear.** Two kinds of key see the feed differently:

| Key | Copies of multi-organization activities |
|---|---|
| Restricted to one organization | Returns that organization's copies |
| For the parent organization | Never returns copies |

The second row has no exception for filtering. A parent-organization key that narrows the request with `organization_ids[]` still receives no copies, so that filter does not reproduce what a key restricted to the same organization would return.

**When the list ends.** The `limit` value does not promise a full page. A response can hold fewer than `limit` activities while `has_more` is `true`. Page length therefore says nothing reliable about the end of the list, and a client continues requesting pages until `has_more` is `false`.